When a developer already has the ID of one spend limit increase request and wants only that request, the Claude API offers a lookup by ID. The ID is appended to the collection path and the call is made with GET:

```
GET /v1/organizations/spend_limit_increase_requests/{spend_limit_increase_request_id}
```

This retrieval operation is titled Get Spend Limit Increase Request in the Claude API's organization reference.